**Q: Suppliers don't always reply in the format you ask for. How does Claude for Manufacturing structure their bids, and what happens to the winning one?**

Bids follow `supplier-bid.md`, the plugin's eighth handoff contract, dated 2026-10-13 and part of the supplier RFP loop. A handoff contract defines the data one skill emits and another consumes. Here `supplier-quote-request` emits each bid at ingest, plus the selection record when the buyer decides. The same skill consumes the bids for comparison, and `quote-build` takes the awarded bid as an outside-processing line.

The contract is the shape that the mandated response format in `skills/supplier-quote-request/reference/bid-comparability.md` asks for. As a result, an off-format bid shows exactly which fields it did not supply. It is used in chain 5 and in quote-triggered sourcing.